**One made-up variable name for two deployments**

A ticketing startup runs its event-blurb generator in two places: Claude Platform on AWS and Claude Models on Google Cloud (Anthropic managed). A developer put the workspace identifier into a variable he named himself, `WORKSPACE`, in both environments, and no code passes it along.

Both TypeScript clients, each in beta, accept a workspace ID in two ways: the `workspaceId` constructor option, or an environment variable specific to that client.

| Client | Package | Environment variable |
|---|---|---|
| `AnthropicAws` | `@anthropic-ai/aws-sdk` | `ANTHROPIC_AWS_WORKSPACE_ID` |
| `AnthropicGoogleCloud` | `@anthropic-ai/google-cloud-sdk` | `ANTHROPIC_GOOGLE_CLOUD_WORKSPACE_ID` |

He can rename the variable in each environment to the name in the table. He can also keep his own variable and hand its value to the constructor:

```typescript
const client = new AnthropicAws({
  workspaceId: process.env["WORKSPACE"]
});
```

`AnthropicGoogleCloud` takes `workspaceId` in its constructor in the same way.